**I'm already counting compaction pauses in my Python agent on the Claude Messages API. How do I turn that count into "we've spent enough, finish up"?**

Multiply the count by your trigger value and compare the result with your budget. With threshold compaction (beta `compact-2026-01-12`, `pause_after_compaction` enabled), the check runs after each pause:

```python
TRIGGER_THRESHOLD = 100_000
TOTAL_TOKEN_BUDGET = 3_000_000

if n_compactions * TRIGGER_THRESHOLD >= TOTAL_TOKEN_BUDGET:
    messages.append({
        "role": "user",
        "content": "Please wrap up your current work and summarize the final state.",
    })
```

With these example values, the condition becomes true at the 30th compaction. Append the wrap-up message after the assistant message that holds the `compaction` block. The product is an estimate of cumulative usage, not an exact count.